**I use Claude Docs by keyboard, and getting through comments seems to work differently from one doc to the next. What's the pattern?**

Always start by pressing Escape to leave the text, then Tab until you reach the comments; you pass the list of doc tabs first if it's beside the text.

Comments show as margin icons when the panel is narrow (usual beside a conversation), when the page width is set to Wide, or when the doc tabs list leaves no room. There, each Tab moves to the next icon and Return opens it.

Otherwise comments sit beside the text. Tab moves onto them once, the Down or Up arrow moves between them, and Return or Space opens one.

Inside an open comment, Return enters the reply field and Escape closes the comment.